**Which CREparser Deal Review tools start with cre_?**

Eight tools in the Claude marketplace listing for CREparser Deal Review carry the "cre_" prefix, and they are the general document and account tools:

- cre_account
- cre_combine_pdfs
- cre_delete
- cre_open_upload
- cre_prepare_upload
- cre_read_document
- cre_read_pages
- cre_search_text

Their names cover the account, uploads, combining PDFs, deleting, reading documents or pages, and text search. The connector's other tools are named for a document type instead, with prefixes such as lease_, loan_, om_, rentroll_ and t12_.